**Q: html-plan `doc-quote`: what values can `via` take, and where do the quotes go?**

In the html-plan plugin (anthropics/claude-plugins-community on GitHub), `doc-quote` is the block that records a request in the requester's words. Its `via` attribute accepts one of seven values: `prompt`, `slack`, `github`, `doc`, `email`, `meeting` or `transcript`.

The example in the skill's blocks reference groups the quotes inside a `<details class="thread">` element whose `<summary>` begins with "Why":

```html
<details class="thread"><summary>Why · 2 requests</summary>
  <doc-quote via="prompt" from="the user">add send later to the composer… it must never go out early</doc-quote>
  <doc-quote via="github" from="dana" at="2026-03-02" href="https://…">…</doc-quote>
</details>
```

Here the first request came from the user's prompt and the second from GitHub.